**Cleaning up stray personal accounts**

While OneLogin was sending Claude mismatched emails, several of Kofi's marketing colleagues signed in and ended up in free accounts of their own, outside the company's Enterprise organization. Kofi has since corrected the mapping and completed the full sync. He wants those accounts gone and no new ones appearing.

These are rogue free accounts. If organization creation was not restricted during a OneLogin SSO/SCIM email mismatch (seat provisioning and single sign-on using different emails), people may have inadvertently created free personal Claude accounts. Kofi contacts Anthropic Support to have them removed. To prevent future occurrences, he enables "Restrict organization creation" in the organization's Identity and access settings. With that recommended setting on, a person whose login has no matching seat sees "Account creation is blocked" instead. The scenario covers Enterprise plans and Console organizations using SCIM provisioning.